**What happens when a study device malfunctions**

When a device fails to operate as intended, two parties hear about it immediately, the sponsor and the manufacturer, and return of the device for analysis may be required. A malfunction belongs to a wider group of intervention-specific events that must reach the sponsor within 24 hours and are handled by management algorithms specific to the protocol. That group is called events of special interest in Anthropic's clinical trial protocol skill.